The OilPriceAPI plugin for Claude, listed on claude.com as "OilPriceAPI — Oil, Gas & Commodity Prices", comes with 26 tools. Its listing names five areas that those tools cover: spot prices, price history, futures, alerts and market briefs. The listing's own short form of this reads "26 tools: spot, history, futures, alerts, market briefs."